**Two mistakes when customizing Claude Code's auto mode classifier**

Custom classifier entries that have no effect may be sitting in a project's settings, which the auto mode classifier in Claude Code disregards; they only count in `~/.claude/settings.json`. Entries that replace the built-in rules rather than extending them point to a list missing `"$defaults"`. Both problems are avoided by an `autoMode` block like this one in your user settings file:

```json
{"autoMode": {
  "environment": ["$defaults",
    "Source control: github.com/example-org and every repo under it",
    "Trusted internal domains: *.internal.example.com"],
  "allow": ["$defaults",
    "Deploying to the staging namespace is fine, it's isolated from production and resets nightly"]
}}
```